Some setup answers describe a company as a whole, while others depend on the particular legal plugin. Playbook positions, review framework, house style and supervision model are examples of the second kind and stay with each plugin. Practice setting, company name, industry, what the company sells, size, jurisdictions, regulators, risk appetite and escalation names are the first kind: they go into one shared company profile, and Claude should not re-ask them once that profile exists. This division is drawn by the `cold-start-interview` skill of the ip-legal plugin in anthropics/claude-for-legal.